Long conversations on the Claude API eventually need shrinking, and cutting them in client code leaves the kept turns' `thinking` blocks unable to pass the preserved-thinking prefix check. Server-side compaction and context editing sidestep that break. So does simple compaction, in which the request holds a summary plus the new turn and no older history. To retain recent turns after client-side truncation or keep-tail compaction and have their thinking verify, place them behind an on-demand compaction block, with any sliding window summarizing instead of only discarding. That requires the `compact-2026-09-04` beta.